A developer building a chat assistant worries that if one model decides everything and also handles every small chore, customers will wait too long for replies. J.Crew's Style Advisor, the AI stylist on JCrew.com launched November 12, 2026, divides the work between two models in each conversation. Claude Sonnet 5.5 acts as the stylist and decides each step of the response. Claude Haiku 5.5 handles quick, focused tasks, which is what lets Style Advisor answer quickly. The split assigns the step-by-step decisions to Claude Sonnet 5.5 and the small, fast jobs to Claude Haiku 5.5. The developer can compare that division with his own design when deciding which work needs which model.